Turn one of a geometry tutoring app works well: a remote tool draws a triangle and the student sees it. The follow-up, "Which angle is largest?", fails with a 400 error. Follow-ups run through an older code path that sends `mcp-client-2025-11-20`.

The app uses the MCP connector, the Messages API beta that calls tools on remote Model Context Protocol (MCP) servers. A request holding an image inside an `mcp_tool_result` block is rejected with a 400 under any `mcp-client` header other than `mcp-client-2026-11-21`. Return the assistant message unchanged and keep that header on every turn. In Python, where `first` is the earlier response and `messages`, `mcp_servers` and `tools` come from the first request:

```python
second = client.beta.messages.create(
    model="claude-opus-5-6",
    max_tokens=4096,
    betas=["mcp-client-2026-11-21"],
    mcp_servers=mcp_servers,
    tools=tools,
    messages=messages + [
        {"role": "assistant", "content": first.content},
        {"role": "user", "content": "Which angle is largest?"},
    ],
)
```

The returned images count toward the request's image limits.